**Forum answer: "I set `drop_block` and it isn't working"**

> My computer use agent on the Claude API deletes old screenshots. The model has preserved thinking, and I run it with `thinking.type` set to `"between_tools"`. I added `"drop_block"`, but it has no effect.

That combination is unsupported: `"drop_block"` doesn't work when `thinking.type` is `"between_tools"` or `"disabled"`.

The underlying problem is that, on a model with preserved thinking, taking a screenshot out of the history invalidates every thinking block that comes later in that history. Sending those blocks can produce a 400 error. You have three ways forward.

**Stop deleting screenshots.** For models with preserved thinking, on-demand compaction (in beta) is the recommended way to shorten history. Pruning is the recommendation for other models.

**Switch to adaptive thinking and let the API drop the blocks.** Send the beta header `thinking-binding-controls-2026-08-01` and this request setting:

```json
{
  "thinking": {
    "type": "adaptive",
    "block_binding": {
      "prefix_mismatch_behavior": "drop_block"
    }
  }
}
```

The header and both values have to go on the first pruned request and on all later ones, so don't treat them as a one-time repair.

**Keep your thinking type and remove the blocks in your own code.** With `"between_tools"` or `"disabled"`, on a model that accepts the value, find the earliest screenshot that you pruned. Then delete every `thinking` block and every `redacted_thinking` block after that point.

The last two routes share a cost. Claude continues the task without the dropped reasoning, and that can mean more output tokens. If you do prune, take out several screenshots at a time.